**What comes back after I archive an issuer?**

*I assumed archiving a federation issuer in the Claude API would return an empty body. Is there anything to parse?*

There is. `POST /v1/organizations/federation_issuers/{federation_issuer_id}/archive` returns a `FederationIssuer` object, which describes the registered external OIDC identity provider. In a sample 200 response, `type` is `"federation_issuer"` and `id` starts with `fdis_`. An excerpt:

```json
{
  "id": "fdis_01SDCCSbTxrXDpWc1phhtcfK",
  "archived_at": "2019-12-27T18:11:19.117Z",
  "issuer_url": "https://token.actions.githubusercontent.com",
  "name": "github-actions",
  "type": "federation_issuer"
}
```

The full sample also contains `archived_by_actor_id`, `check_jti`, `created_at`, `created_by_actor_id`, `jwks`, `jwks_polling_disabled_at`, `max_jwt_lifetime_seconds`, `poll_status`, `updated_at` and `updated_by_actor_id`. If the issuer had been archived earlier, `archived_at` holds the original value. The call requires an OAuth access token with the `org:admin` scope.